**A pairing session on a Go service that calls Claude through Google Cloud**

Priya was asked to point a Go service at Claude Models on Google Cloud (Anthropic managed), the offering in which Anthropic operates the Claude API. Tomas sat beside her.

"Is there a special Google library to install?" she asked.

"No, it's the Anthropic SDK for Go. Both Google Cloud offerings use it, and the client you build decides the target. You want `googlecloud.NewClient()`. If you see `vertex.WithGoogleAuth()`, that code talks to the other offering, Claude Models on Google Cloud (Google managed)."

"The Java team mentioned `GoogleCloudBackend`."

"Same idea. Their counterpart for Google managed is `VertexBackend`. In every SDK the name contains `GoogleCloud` or `Vertex`, and Go spells them in lowercase."

She opened a saved request. "Does the format change from what we send to the Claude API?"

"It doesn't. The path is `/v1/{endpoint}`, the version goes in the `anthropic-version` header, and both the model and the streaming switch are body fields." He typed the two fields:

```json
{
  "model": "claude-haiku-4-5-20251001",
  "stream": true
}
```

"That's a dated ID from before Claude 4.6. Should I edit it?"

"Not for Anthropic managed. Claude API IDs are used as they are, for earlier models and for Claude 4.6 and later alike. What you will notice is the URL: it contains the workspace ID and ends in something like `.../invoke/v1/messages`."

"And authentication? My laptop has Application Default Credentials, and I already use them with Google managed."

"Google Cloud credentials work for both offerings, but your existing grant won't cover this one. Each offering has IAM roles of its own, and access is given separately."